**Q: Can I treat Expression, Connection, and Distinctiveness as three independent scores? And does bringing AI into my process leave them alone?**

No on both counts. The Creative Value Lens lesson in Claude Academy's AI Fluency for Creative Work course says the three dimensions push and pull on each other. Expression is the experience a work produces, Connection is the relationship it facilitates, and Distinctiveness is what makes it unlike any other work. Pushing one of them harder can cost you another, a trade-off the lesson's exercise has you rehearse. The lesson also states that introducing AI into creative work changes these dimensions, so don't assume they hold still once AI is part of your process.